**`tool_result` shape for computer toolset members**

A `tool_result` for a member of Claude Platform's computer use toolset (`computer_toolset_20260801`) includes `type`, `tool_use_id`, `toolset_name` and `content`. The `tool_use_id` is the `id` of the `tool_use` block being answered. `"toolset_name": "computer"` appears on every result, errors included. The `content` is either a string or a list of content blocks, such as a screenshot image. In this Python example, `block` is Claude's `tool_use` block.

```python
result = {
    "type": "tool_result",
    "tool_use_id": block.id,
    "toolset_name": "computer",
    "content": "clicked at current cursor",
}
```